Organization settings in the Claude Console is where a user finds the ID of the Anthropic organization that a Terraform configuration refers to. That ID is passed as the `organization_id` argument, replacing the zeros used as a placeholder below. The argument belongs in the `provider "anthropic"` block of the Anthropic Terraform provider.

```hcl
provider "anthropic" {
  organization_id = "00000000-0000-0000-0000-000000000000" # From Organization settings in the Claude Console
}
```